Genius Council, a Claude marketplace plugin by Lex from SigmaStudioz, does not necessarily give all ten of its problem-solving habits a voice on a decision. Its listing says that it seats only the council members whose habit, or way of working, changes the answer on the supplied facts. Each member who is seated then gives a take built on the numbers supplied with the decision.